**Which research-agent runs have memory**

Not every run of the research agent in the Claude Cookbook context engineering example (March 20, 2026) can write persistent notes. The baseline run, the tool-result clearing run and the compaction run work without the Claude API memory tool (`memory_20250818`). Its spec is defined up front as `MEMORY_TOOL_SPEC`, yet it joins the tool list under a single condition in the Python loop:

```python
if memory_handler is not None:
    tools.append(MEMORY_TOOL_SPEC)
```

The switch is therefore the `memory_handler` argument to `run_research_session`, whose default is `None`.